**I restarted Claude Code and "task output swap refused" came right back, several times now. What's going on?**

A refusal that repeats points to another process working inside Claude Code's temp directory during your session, replacing, linking, or removing entries there. Claude Code stores each Bash command's output in a file under that directory and refuses to use the path once it no longer leads to the file it created.

Move the temp directory out of that process's reach. Set the environment variable `CLAUDE_CODE_TMPDIR` to a directory that nothing else manages, then restart Claude Code. Check your version as well, because releases before v2.1.260 sometimes showed this message without any link or moved directory.